**Q: What is `BetaFallbackState` for, and can I share one across all my users?**

Create one per conversation rather than one for everybody. In the Claude Python SDK, `BetaFallbackState` is the state object for client-side fallback, the beta middleware that retries refused requests on your listed models. It records which model took over after a refusal, so later turns in that conversation skip the model that declined. It has to accompany every request in the conversation, which in Python means a `with state:` block around each call:

```python
from anthropic import Anthropic, BetaFallbackState, BetaRefusalFallbackMiddleware

client = Anthropic(
    middleware=[BetaRefusalFallbackMiddleware([{"model": "claude-opus-4-8"}])],
)
state = BetaFallbackState()

with state:
    response = client.beta.messages.create(
        model="claude-opus-5-5",
        max_tokens=1024,
        messages=[{"role": "user", "content": "How do I prevent buffer overflows in C?"}],
    )
print("Served by", response.model)
```

Reuse that `state` for the conversation's next turn.